**When a fixed proxy and a PAC script are both pinned**

Suppose the managed configuration for Claude Desktop on 3P contains a proxy address such as `http://proxy.example.com:8080` and also a proxy auto-configuration script address such as `http://wpad.example.com/proxy.pac`. The script decides the routing in that case. An administrator who expected the fixed address in `egressProxyUrl` to apply should check for a second key, because on Claude Desktop 1.44121.1 or later the key that prevails is `egressProxyPacUrl`.